A newsroom moves a reporter from the sports desk to the investigations desk, and the assignment tool records the change instantly. In Claude Enterprise (claude.ai), though, she stays in the sports group until someone remembers to move her. The tool's developer wants the transfer to happen in the same step.

The Admin API's group member endpoints fit, because they change who belongs to a group:

- `GET /v1/organizations/rbac_groups/{rbac_group_id}/members` reads a group's members.
- `POST /v1/organizations/rbac_groups/{rbac_group_id}/members` adds a member.
- `DELETE /v1/organizations/rbac_groups/{rbac_group_id}/members/{user_id}` removes a member from that group.

For the transfer, the tool sends `POST` with the investigations group's ID in the path, then `DELETE` with the sports group's ID and the reporter's user ID. The Enterprise Admin API key needs `read:rbac_groups` to read and `write:rbac_groups` to add or remove. Groups exist only for Claude Enterprise organizations.